**New to MCP here. Can I work on a proposal whenever I like, and does it need someone backing it?**

You can develop it at any time, and it does need a sponsor. Under SEP-3398, accepted on 2026-10-14, each SEP (a proposal for the Model Context Protocol) is sponsored by a Working Group or by the Core Maintainer group. Proposal development continues year-round, but review follows a schedule: all SEP types use the scheduled Core Maintainer review window. That window opens 6 months before a specification release and closes at the soft freeze, 2.5 months before release. The published release calendar has the exact dates for each cycle.